`bridge.claudeusercontent.com`, the WebSocket bridge for the work across apps feature of the Claude for M365 add-in in Anthropic API (1P) deployments, is subject to the organization's Claude IP allowlist when IP allowlisting is enabled. Anthropic compares the address that each connection arrives from with that allowlist. If the organization's proxy sends traffic for this domain out through an address missing from the allowlist, work across apps stops, and the rest of the add-in keeps working.